`browser_state` is a content block that appears in the result of `navigate`, a member (individual action) of the Claude Platform browser use tool. It reports the tab that was loaded and sits alongside a text block in the `tool_result` content. In this example the tab entry has a `tab_id`, `title`, `url`, and `active` value:

```json
[
  { "type": "text", "text": "Navigated to https://example.com/docs" },
  {
    "type": "browser_state",
    "tabs": [
      {
        "tab_id": "tab-1",
        "title": "Documentation",
        "url": "https://example.com/docs",
        "active": true
      }
    ]
  }
]
```